A board game publisher wants to try five different editing briefs on one rulebook. The developer has uploaded `rules.md` once through the Files API and worries that the first experiment will alter the text, leaving later runs with a different starting point.

Claude Managed Agents (beta) prevents this by design. Mounting, meaning adding an uploaded file to a session's `resources` array, gives the agent a read-only copy inside the sandbox. The agent can read that copy, and it has no way to modify the original upload. All five experiments can therefore reference the same uploaded file and begin from identical rules.

Any revision has to be saved under a new path in the sandbox, so each brief should name a fresh location for the edited rulebook. Every mount gets a new `file_id` for its session copy, and such copies do not count against storage limits.